**I assumed Grain gives Claude separate search tools for people, companies and meetings, and not only one catch-all search. Is that correct?**

That is correct, and it has general tools too. Grain's listing in the Claude marketplace names `search_persons`, `search_companies` and `search_meetings` as distinct tools. It also lists `search_recording_segments` and `citation_search`. Alongside these five are two tools with general names, `search` and `fetch`. That makes seven search and retrieval tools in this group for Grain, a product that captures and transcribes meetings so that Claude can use them in your work.